**Q: Windsor.ai for CRM & Pipeline: what reports does it produce?**

The Claude marketplace listing for the plugin names five groups of reports. By campaign, it gives cost per lead, cost per opportunity and cost per won deal. Per channel, it sets closed-won revenue against ad spend. It also lays out the funnel from impressions to won deals, shows pipeline by stage, and reports win rate by source. These draw on the CRM, ad accounts and Google Analytics 4 data that the plugin connects to Claude through Windsor.ai.